Cancelling Claude Code's automatic continue, the feature that waits for a claude.ai usage limit to reset and then resumes the interrupted task, lasts for the current reset window. After the cancel, nothing continues until you either send a prompt or run `/rate-limit-options` and pick the row that starts **Wait here, then continue automatically**. Claude Code won't begin another wait on its own during that same window. The next reset window starts fresh. Automatic continue requires Claude Code v2.1.234 or later.